An analyst builds a dashboard that counts, per workspace, how many agents teams create and retire on the API platform. The totals don't add up, because some records have no workspace and his grouping step drops them.

The records are valid. In the Compliance API feed at `GET /v1/compliance/activities`, the activities `platform_agent_created`, `platform_agent_archived` and `platform_agent_deleted` have a `workspace_id` field that is optional and nullable. When it is set, it is a tagged workspace ID such as "wrkspc_01HX...". It is optional because org-scoped credentials may not resolve a workspace at request time.

The dashboard should therefore accept both a missing `workspace_id` and a null one, for example by counting those activities in a "no workspace" row. To follow one agent across its events, he can use `agent_id`, a string such as "agent_01HX..." that each of the three activities carries.